**Q: Users attach animated GIFs to bug reports, and I forward them to the Claude API as images. Does Claude see the animation, and am I billed for every frame?**

No on both counts. When an animated GIF arrives as image input, the Claude API uses its first frame only. As a result, the GIF counts as the same number of input tokens as a PNG of that first frame. Anthropic relied on this in an issue-triage measurement, where the Claude Sonnet 5.5 runs received a first-frame PNG in place of the GIF sent in the Claude Sonnet 5 runs. If the bug only becomes visible later in the animation, sending the GIF won't show it to the model.